What should go first when a board game rules assistant stops using its own Amazon S3 bucket with Claude Platform: the AWS permissions or the workspace setting? The developer would like to revoke permissions immediately and tidy up later.

With customer-owned storage for Enterprise Frontier Safeguards (EFS), which is in beta, the order is the reverse. The bucket comes off each workspace first. It then shows as **Draining**, and the developer keeps it along with Anthropic's access. Removing that access is the last step, done only after the storage destination's delete finishes or the Anthropic account team says to proceed.

The first step has a consequence to weigh beforehand: a workspace that stops sending Sealed Safety Data to the bucket leaves EFS.